**Recovering a wiped draft and finding a session**

A designer spends ten minutes writing a prompt in Claude Code, with a pasted error log and two screenshots, and then presses Ctrl+C by mistake. Later he struggles to locate one session among many.

Claude Code 2.1.288 added recovery for a prompt cleared with Ctrl+C. Pressing Up on the empty prompt brings the draft back, including pasted text and images, so his log and screenshots return with the words.

The same release added two ways to move around the agents view. Ctrl+F finds a session by name, and Alt+↑/↓ jumps between groups. If those keys don't suit him, he can rebind both in keybindings.json, and rename can be rebound there too.